**I belong to two Anthropic organizations. Does it matter which one I'm signed in to when I connect our S3 bucket for EFS?**

It does. To connect an Amazon S3 bucket for customer-owned storage in Enterprise Frontier Safeguards (EFS, beta), sign in to the Claude Console under the Anthropic organization whose workspaces are going to use that bucket. The IAM roles that give Anthropic access to the bucket accept the ID of that organization and no other. Work out which of your two organizations holds the workspaces whose Sealed Safety Data should land in the bucket, and connect it from there.